**After building `tunnel-gateway` or `tunnel-client` for a forward proxy**

Building an image for a forward proxy doesn't finish the job in a Claude Enterprise MCP tunnel on Docker Compose, because the deployment still has to be pointed at it. Sign in to your registry on each host that runs the stack. Then open `.env` and write each built image's address as `<repository>@<digest>`. A `tunnel-client` build goes in `TUNNEL_CLIENT_IMAGE`, and a build of `tunnel-gateway`, the proxy image, goes in `PROXY_IMAGE`.